# Exercise: Give an Event Poller a Real Ten-Minute Limit (Claude Managed Agents, Python)

**Task.** A scheduled job watches a Claude Managed Agents session (beta) by polling, which means fetching the session's events repeatedly. The job must give up after ten minutes. A colleague proposes raw HTTP with `timeout=(5, 60)` in `requests` or `httpx.Timeout(120)` in `httpx`, and no other limit. Explain the flaw and write a better version.

**The flaw.** Neither setting bounds the total duration of a call. Both are per-chunk read timeouts, and they reset every time a byte arrives. A response that trickles in slowly never trips them and can block forever. For this reason, prefer the Anthropic Python SDK to raw `requests` or `httpx` when polling session events.

**Step 1: fetch with the SDK.** `events.list` returns an object whose `data` holds the events, each with a `type` and an `id`.

```python
events = client.beta.sessions.events.list(session_id=session.id)
for event in events.data:
    print(f"{event.type}: {event.id}")
```

**Step 2: own the deadline.** Track `time.monotonic()` at the level of the loop and leave explicitly. Here `job_finished` is a function that you write.

```python
import time

deadline = time.monotonic() + 600
while True:
    if time.monotonic() >= deadline:
        raise TimeoutError("stopped polling after 10 minutes")
    events = client.beta.sessions.events.list(session_id=session.id)
    if job_finished(events.data):
        break
    time.sleep(5)
```

**Alternative for async code.** Wrap the call in `asyncio.wait_for()`. In this snippet, `fetch_events` is your own coroutine:

```python
events = await asyncio.wait_for(fetch_events(), timeout=600)
```

Either technique is a way to set the hard wall-clock deadline that a per-chunk read timeout does not provide.